**Q: Two MCP maintainers I work with are at odds. Nobody broke the Code of Conduct, they just can't agree or get along. Can the Governance Working Group mediate?**

It can't under v0.1 of its charter. Maintainer disputes and interpersonal conflict resolution outside the Code of Conduct are explicitly out of scope for the Model Context Protocol's Governance Working Group in that version. The charter leaves one narrow opening: scoping a possible escalation path for such disputes is a candidate future deliverable. That would mean working out what a path might look like, and it is only a candidate. The group claiming the dispute-resolution role for itself is not a candidate deliverable.